A developer at an online music academy logs each student's arrival in an embedded lesson. When a student's connection drops and returns, or the student is held before being admitted, the log shows the same arrival twice.

Step 4 of the Meeting SDK Web 5-Minute Preflight Runbook, in the Zoom plugin for Claude, covers event and state handling for Zoom Meeting SDK Web apps. It gives three instructions. Meeting and session state changes should be correlated with participant identity and role. Reconnect and waiting-room transitions should be handled explicitly. Callback, promise and event handlers should be kept idempotent, meaning that running one again has no further effect, "to avoid duplicate actions."

For the academy's log, the developer ties each state change to a specific participant and role, writes explicit handling for reconnects and the waiting room, and makes the arrival handler safe to repeat.